**Our self-hosted Claude Managed Agents environment on Kubernetes has already run sessions. Do the existing sandboxes survive turning on the egress gateway?**

No. Sandboxes created before you enable `cma-egress` can't start their workers afterward, so you delete all of them. Doing so permanently erases the `/workspace` files of every session in the environment, finished sessions included. Copy out what you need first, then run:

```bash
kubectl -n cma scale deployment cma-dispatcher --replicas=0
kubectl -n cma delete sandboxwarmpools --all
kubectl -n cma delete sandboxclaims --all
```

Google Kubernetes Engine (GKE) needs one more command:

```bash
kubectl -n cma delete sandboxes --all
```

Keep running `kubectl -n cma get sandboxes,pods,pvc` until it returns nothing. An environment that has never run a session can skip this cleanup.